**Matching the voice of a legal reply to its situation**

A reply to an existing partner and a reply to an adversarial party or a new counterparty may call for different tones. The same holds for a routine inquiry as against a contentious matter or regulatory investigation, for a standard timeline as against an expedited one, and for readers who are internal or external, business or legal, an individual or a regulatory authority. These contrasts are grouped as relationship, sensitivity, urgency and audience, the four tone factors that Anthropic's Legal Productivity Plugin gives Claude in the `/legal-response` skill.